**I was about to clone our Claude managed agent just to run one test with global routing, since the original is pinned to `"us"`. That's the only way, right?**

A second agent isn't needed. In Claude Managed Agents, the `inference_geo` value pinned in an agent's model configuration decides where model inference runs for its sessions, but an individual session can override it. You supply the override at session creation, so decide on the geography before you start the test session and give it `"global"` at that point.

The only two values are `"us"`, for US-based infrastructure only, and `"global"`, for any available geography. Managed Agents data residency works with select models on the Claude API and Claude Platform on AWS.